Lovable, the startup that turns plain-language app descriptions into software, launched in November 2024, according to Anthropic's customer case study on the company. The case study reports that Lovable reached $200 million in annualized recurring revenue (ARR) 12 months after that launch. At the time the case study was written, Lovable's ARR stood at $400 million.